**Q: I've got a memory store set up through the Claude Platform's beta Bedrock API. How do I actually add, read, change and remove the individual memories in it?**

Memories sit inside a memory store, so their paths in the beta Bedrock API all begin with the store's ID. On the `memories` collection, `POST` creates a memory and `GET` lists the memories. Adding `{memory_id}` targets a single memory, where `GET` retrieves it, `POST` updates it and `DELETE` deletes it.

```
POST   /anthropic/v1/memory_stores/{memory_store_id}/memories
GET    /anthropic/v1/memory_stores/{memory_store_id}/memories
GET    /anthropic/v1/memory_stores/{memory_store_id}/memories/{memory_id}
POST   /anthropic/v1/memory_stores/{memory_store_id}/memories/{memory_id}
DELETE /anthropic/v1/memory_stores/{memory_store_id}/memories/{memory_id}
```

`POST` appears twice: on the collection path it creates a memory, and on the path ending in `{memory_id}` it updates one.